**Q: I never call my LSP plugin directly. Will Claude Code flag it as unused?**

Not while its language server is doing work in your sessions. Claude Code counts a plugin's language server as used whenever the server delivers diagnostics or answers a code navigation request. So an LSP plugin with an active server stays out of the **Not used recently** group on the **Installed** tab of `/plugin`, even if you never invoke anything from the plugin by name. That group is where an enabled marketplace plugin you installed goes after at least 14 days and 10 sessions without use, and diagnostics or navigation answers from the language server count as use.